# After the Fetch: The Order of Work in `tres-export-3rd-party-contacts`

`tres-export-3rd-party-contacts`, a skill in the TRES Finance plugin for Claude Code, turns the results of the TRES GraphQL query `accountTxsSummary` into an XLSX contacts workbook. Once all results are collected, its instructions proceed in this sequence.

**First, duplicates are merged.** One address can show up in several results, whether as casing variants of the same EVM address or as one row for sender context and another for receiver context. The merge key is the lowercased `accountIdentifier`. The first occurrence supplies the casing that is kept, while inflow and outflow transaction counts and fiat values are added up. Rows with an empty or null identifier are skipped.

**Second, the list is ranked** by inflow plus outflow fiat value, largest first.

**Third, networks are inferred.** The API supplies no network, so a best-effort heuristic reads the address format. Several rules rely on a prefix only: `cosmos1` means Cosmos, `osmo1` means Osmosis, `terra1` means Terra, `bnb1` means BNB Beacon Chain, and either `addr1` or `stake1` means Cardano. An address of 26–35 characters that starts with `D`, `A`, `L`, `M` or `ltc1` is labelled Litecoin/Dogecoin, which the skill flags as a best guess.

**Fourth, the workbook is built** in Python using `openpyxl==3.1.5`. The run halts here if the library is not installed. In that case the skill has Claude stop and ask the user to run:

```
python3 -m venv .venv && .venv/bin/pip install openpyxl==3.1.5
```